# Corresponding Source and System Libraries in GPLv3

The anthropics/skills repository on GitHub reproduces the GNU General Public License v3.0 (GPLv3) in its `THIRD_PARTY_NOTICES.md` file as the license for FFmpeg 7.0.2. Object code, in this license, is any non-source form of a work, and to convey a work is to propagate it so that other parties can make or receive copies. Section 6 allows a covered work (the licensed Program or a work based on it) to be conveyed as object code under the terms of sections 4 and 5, provided the machine-readable Corresponding Source is also conveyed under the license in one of the listed ways. Option 6(a) puts the object code in a physical product accompanied by that source on a durable physical medium customarily used for software interchange.

Corresponding Source means all the source code needed to generate, install, modify and, for an executable work, run the object code, together with the scripts that control those activities. It takes in interface definition files associated with the source files, and the source for shared libraries and dynamically linked subprograms that the work is specifically designed to require. Anything users can regenerate automatically from other parts may be omitted. A work in source code form is its own Corresponding Source.

General-purpose tools and generally available free programs are excluded when they are used unmodified and are not part of the work. System Libraries are excluded too. These are items, other than the work as a whole, that come in the normal packaging of a Major Component without being part of it, and that serve only to enable use with that component or to implement a Standard Interface with a publicly available source implementation. Major Components are essential operating system parts (kernel, window system), compilers used to produce the work, and object code interpreters used to run it.